**Spatial reasoning limits and Claude's coordinate accuracy**

Spatial reasoning, Claude's ability to judge where things are in an image, has limits, and these affect the bounding boxes and points returned through the Claude API. Accuracy is best with two practices in place. The prompt should state the coordinate format expected, for instance `[x1, y1, x2, y2]` in pixel coordinates. Results should also be spot-checked visually before the pipeline is used to process images at scale.